Calculating a show-up rate is one task the Livestorm plugin's examples cover, through the prompt "Pull attendance and registration numbers for last month's events so I can calculate the show-up rate". Checking roles is another: "List all team members with admin role across our Livestorm organization". The remaining examples on the plugin's Claude marketplace page ask Claude to set up a product demo with morning and afternoon sessions, register 50 signups for a product webinar, and rank by engagement the registrants who stayed longer than 30 minutes.